Wording for a call to action can be matched to where it appears. "Talk to our team" suits a case study, "Link in bio" or "Save this for later" a social media post, and "Claim your spot" an email. A landing page can use "See pricing", "Get a demo" or "Start free trial", while a blog post can invite readers to "Subscribe for weekly insights". These pairings are among the examples by context in the content-creation skill of the marketing plugin, in Anthropic's knowledge-work-plugins GitHub repository.